Every sample script at a genealogy startup begins with ten lines that read a secret from a text file and hand it to the Claude connection object. Aisha wants that boilerplate gone. The Claude API quickstart builds the Anthropic SDK client, the object that sends requests, with no arguments:

```python
client = anthropic.Anthropic()
```

```typescript
const client = new Anthropic();
```

```csharp
var client = new AnthropicClient();
```

```go
client := anthropic.NewClient()
```

Those lines are Python, TypeScript, C# and Go respectively. No key appears in the code because the SDK finds credentials by itself. It reads the `ANTHROPIC_API_KEY` environment variable automatically. After a developer signs in through the `ant` CLI with `ant auth login`, the SDK uses those credentials instead, unless `ANTHROPIC_API_KEY` is set. CLI sign-in is the recommended choice for local development.